How a user updates the practice profile in Anthropic's litigation-legal plugin depends on the need. A quick change calls for editing the profile's `CLAUDE.md` file by hand. A complete re-interview uses `--redo`. Firm associates and solo practitioners who want to carry the existing profile over to a new matter use `--new-matter`, and anyone who wants to re-check which integrations are connected uses `--check-integrations`. For example:

```
/litigation-legal:cold-start-interview --new-matter
```

All four routes are laid out in the closing note of the plugin's `cold-start-interview` skill, in the claude-for-legal GitHub repository.